**Q: I'm getting a new work computer next week. Will my old chats and archived Cowork tasks come along, attachments and all?**

They come along if they fall inside the date range you select when you export. In Claude Desktop connected to Claude for Government, the export zip file includes those chats and Cowork tasks, archived tasks included. Each one brings its attached files, its output files, and what Claude read from files and connectors.

One step remains on the new computer: you have to trust each chat or task the first time you continue it. When you send your first message in an imported conversation, Claude Desktop shows a **Resume imported session?** prompt. Click **Trust and resume** to continue.